**Keeping Claude's token use down without a cutoff**

To rein in output without cutting a response off midway, a user can set a task budget or ask for brevity in the prompt. These act as guidance the model is trained to follow, so it aims to wrap up as it nears the limit instead of running into a wall. The effort setting influences consumption but imposes no ceiling, and Claude may finish well short of what effort allows. Lydia Hallie's Claude Code article (July 7, 2026) names a single hard limit, mainly of interest to API developers, which truncates mid-stream: `max_tokens`.